The CMEK key check, which tests a customer-managed encryption key from AWS KMS, runs differently in each Claude product. Claude Platform leaves it to you: click **Verify** beside the key in the **Encryption keys** list, and the result is **Connected** or **Connection failed**. Claude Enterprise runs it after you click **Add**, taking up to 30 seconds. Success there reads **Encryption key configured.**, after which you click **Done**; failure reads **The encryption key couldn't be added.**